Noor has just shut off Claude's access to her publishing company's AWS account: she stopped new sign-ins and used **Revoke active sessions** on the IAM role. Her manager asks how she knows that Claude didn't get back in.

CloudTrail answers that for a Claude Tag AWS role. Noor allows a few minutes for it to record new events. She then looks in the US East (N. Virginia) region, or in a multi-region trail, for an `AssumeRoleWithWebIdentity` event on the role that succeeded after she revoked the sessions. That action is the one Claude uses to sign in with its identity token.

If she finds such an event, she checks that new sign-ins were really stopped, either by a trust policy that no longer accepts Claude's tokens or by removing the connection from the **Cloud roles** table. Then she revokes the sessions again.